**Q: What changes for my MCP App's inline card when someone uses Claude on a phone?**

On mobile, an inline card (the compact MCP App component embedded directly in the Claude conversation) renders full-width within the conversation. Anthropic's design guidelines ask two things of you there. First, every tap target should be at least 44pt. Second, the content should adapt to narrower viewports without horizontal scrolling, so a layout that is too wide needs to be adjusted to fit rather than left for the user to scroll sideways. The card's general constraints include a height that auto-fits to content, no nested scrolling, and at most 2 actions at the bottom.